# Which Zoom Meeting SDK Chat Callback Should Hold the Code?

A Windows C++ app learns about meeting chat events through a listener. In the chat example of the partner-built Zoom plugin for Claude (repository anthropics/knowledge-work-plugins), step one is to derive a class from `ZOOMSDK::IMeetingChatCtrlEvent` and override eight callbacks. This guide matches each need to the callback that serves it.

**The app must react to a new message.** Put the code in `onChatMsgNotification`.

**The app must track changed text.** Use `onChatMessageEditNotification(IChatMsgInfo* chatMsg)`, which is called when a message is edited. `IChatMsgInfo` is the SDK's message object.

**The app must know that a message was removed, and how.** Use `onChatMsgDeleteNotification(const zchar_t* msgID, SDKChatMessageDeleteType deleteBy)`. The example branches on `deleteBy` three ways. `SDKChatMessageDeleteType_By_Self` means that the sender deleted the message, `SDKChatMessageDeleteType_By_Host` means that the host did, and `SDKChatMessageDeleteType_By_DLP` means deletion by DLP policy.

**The app must respond when chat privileges change.** Use `onChatStatusChangedNotification(ChatStatus* status)`.

**The app must follow meeting chat sharing.** Use `onShareMeetingChatStatusChanged(bool isStart)`, which reports sharing starting or stopping.

**The app must follow a file transfer.** Three callbacks divide this work. The start of a send belongs in `onFileSendStart`, a received file in `onFileReceived`, and progress handling in `onFileTransferProgress`. Each takes a different pointer type:

```cpp
virtual void onFileSendStart(ZOOMSDK::ISDKFileSender* sender) override;
virtual void onFileReceived(ZOOMSDK::ISDKFileReceiver* receiver) override;
virtual void onFileTransferProgress(ZOOMSDK::SDKFileTransferInfo* info) override;
```

The example overrides all eight callbacks even where it does little with them. Its `onFileTransferProgress` body holds only a comment.